**What the reference Stop hook misses in submodules**

The reference Stop hook for Claude Code self-hosted environments, `stop-hook-nudge.sh`, nudges Claude to commit and push its work, but it has two gaps around submodules. First, uncommitted files inside a submodule produce no prompt, so that work exists only on the runner's disk. Second, the hook never checks whether a submodule's own commits were pushed, which means the parent repository can end up pointing at a commit that nobody else can fetch. Self-hosted environments are in public beta on Team and Enterprise plans.